"If we let it request credentials here, can it become any of our service accounts?" Tobias, who runs cloud operations for a game studio, asked this while unblocking Claude inside a protected project.

It can't on the strength of that rule. When a Claude Tag Google Cloud identity connection names a service account, and that account's project is inside a VPC Service Controls perimeter restricting `iamcredentials.googleapis.com`, Tobias adds an ingress rule for the federated identity, meaning the `principal://` or `principalSet://` member he granted access to. The rule lets that identity ask for credentials for service accounts in the project. IAM still decides which service accounts it can act as, so the IAM grants are what he should review.

One risk remains: the rule admits the identity from any network, so the perimeter doesn't stop someone who steals its credentials.